Sorting candidates by the published price list seems the obvious way for a comic-shop cataloguing tool's developer to trim an oversized Claude API speed screening. It's the wrong key.

The quick first pass of a model x effort x thinking sweep runs on the subset of tasks fixed in the decision rules written beforehand. That subset is stratified, large enough for the chosen latency percentile, and keeps the hardest tasks.

When the pass can't hold every configuration (one combination of model, effort and thinking), the developer puts off those with the highest measured cost and seconds per task, never going by list price. Each model stays in at its default settings, so that no model is left out whole from the cataloguing tool's screening.